**Q: My Claude Code session is on `claude-opus-4-7` and my subagent says `model: opus`. I thought an alias always resolved to whatever version it points to, so why is the subagent on 4.7?**

Normally a subagent with an alias does get the version the alias points to. You've hit the same-family case: when a family alias such as `opus` matches the family of the parent conversation's model, the subagent runs on the parent's model. That holds whether the alias comes from the `model` field or from the per-invocation parameter Claude passes. A parent on `claude-opus-4-7` therefore gives you a subagent on `claude-opus-4-7`.

For a different version, write the full model ID in the definition:

```yaml
model: claude-opus-5-5
```